**Can an MCP client describe itself with an icon, or only a server?**

Server-provided implementations were the expected first users of icon and website metadata in the Model Context Protocol (MCP), but that was a forecast and not a restriction. A client may use the same metadata that a server does, since it is available for all implementations. The fields in question are `icons` (images that identify an implementation) and `websiteUrl` (a link to its website), both optional and both proposed in SEP-973, created 2025-07-15.